The `search` skill in Anthropic's enterprise-search plugin lists its triggers in its description. Three example phrases are given: "find that doc about...", "what did we decide on..." and "where was the conversation about...". The skill also applies more generally whenever a user is looking for a decision, document or discussion that could live in chat, email, cloud storage or a project tracker.